One helper in a board-game rules engine's audit keeps running shell commands indefinitely, because its loop is a bare `while True`. The developer wants a ceiling that does not blow up the whole job.

Claude Platform's orchestration mode example has a Python function for this. `run_subagent(model: str, prompt: str) -> str` runs a single workflow subtask as a nested agent loop with a fixed request count:

```python
for _ in range(MAX_SUBAGENT_TURNS):
    ...
return "(subagent hit the turn limit before finishing)"
```

Every request passes `tools=[BASH_TOOL, REPORT_TOOL]`: the bash tool, and a custom `report_findings` tool that ends the task. Nothing else is offered.

Exhausting `MAX_SUBAGENT_TURNS` raises no exception. The caller receives the string above like any other result, so code that cares must check for it. Note that the example's bash handler has no sandbox and runs with the launching process's permissions.